Whether an end customer uses your product or purchases Claude API access from you decides how you register them as a user profile. Product users get the `application` type, which you obtain by omitting `access_type` entirely. A company that purchases API access needs the type spelled out as `passthrough`, as in this Anthropic Python SDK call, which also records your own ID for the customer and the customer's country:

```python
import anthropic

client = anthropic.Anthropic()

profile = client.user_profiles.create(
    access_type="passthrough",
    external_user_details={"reference_id": "cust-8f2a1c", "country": "US"},
)
new_id = profile.id
```